**Finding, fixing and sharing last week's work**

An operations lead made a planning deck with Claude last week. Now a date is wrong, two colleagues want to see the deck, and he is scrolling through old conversations looking for it.

The deck is an artifact, a work product that Claude makes in a conversation and opens beside the chat. Artifacts can be found again in the Artifacts tab in the sidebar. To fix the date, he can ask Claude to change it or edit the deck himself. Claude can be asked to change any artifact, and direct editing works for a design, deck, doc, sheet, board or dashboard. He can then share the artifact with his team.

One condition applies on an Enterprise plan: an organization Owner chooses which kinds of artifact are turned on, so that decision determines which kinds he can use.